**`Tool(param:value)` rules in Claude Code**

`Tool(param:value)` is the form of a Claude Code deny or ask rule that blocks a tool call, or prompts for it, based on one input parameter. `Agent(model:opus)` matches Agent calls requesting the Opus model tier, `Agent(isolation:worktree)` matches Agent calls requesting a git worktree, and `Bash(run_in_background:true)` matches Bash calls that run in the background. Allow rules keep using each tool's specifier syntax, because allowing one parameter value wouldn't establish that the call is safe overall.

```json
{
  "permissions": {
    "deny": ["Bash(run_in_background:true)"]
  }
}
```